**Q: Two different stop reasons on my Claude Code pull request watch this week: one about plan mode, one about running in the background. How do I recover from each?**

Both reasons appear in the `Stopped watching` line printed when a watch ends, a watch being Claude's ongoing work on a pull request after `/ship`'s review or `/steward`. For `this session is in plan mode`, switch out of plan mode, then type the command shown in that line. For `this session runs in the background`, you need a fresh session: open another terminal in the checkout where the branch lives, start `claude`, and enter the command from the line in that new session.